# Design note: what comes after the Claude Code monorepo settings

**Context.** Our monorepo now has per-directory CLAUDE.md files, `Read` deny rules and sparse worktrees for Claude Code. The API package commits this file at `packages/api/.claude/settings.json`:

```json
{
  "worktree": {
    "sparsePaths": [
      ".claude",
      "packages/api",
      "packages/shared"
    ]
  },
  "permissions": {
    "deny": [
      "Read(./**/dist/**/*)",
      "Read(./**/build/**/*)"
    ]
  }
}
```

`sparsePaths` limits a worktree that Claude creates to the listed directories plus root-level files, and the deny rules keep Claude out of build output. Worktree sessions do not load this file, because their working directory is the worktree root, so the deny rules have a second copy in the root `.claude/settings.json`.

**What this does and does not settle.** These settings govern what Claude sees. For a change that touches several packages, the result also depends on how the developer scopes the task and orders its steps. Committed settings do not replace that judgment, so our team guidance has to cover it separately.

**Decision 1: checks after edits.** Claude Code hooks can run linters or type-checkers per directory once Claude has edited files. We will use them so that edits under `packages/api` and edits under `packages/web` each go through that directory's own checks.

**Decision 2: cost before rollout.** The size of a codebase affects how many tokens Claude Code uses. In a large repository, defaults tuned for smaller projects can fill the context window with unrelated instructions and file reads, which costs tokens. Spend limits can be set ahead of a wider rollout, and we will set them before extending Claude Code beyond the current team.